**Knowing when an advisor cap was too small**

An application that limits advice length needs a way to notice when a plan ended early, so it can either allow more tokens or let the executor model carry on with incomplete guidance. For the beta advisor tool (`advisor_20260301`) in the Claude Messages API, the content of the `advisor_tool_result` block shows it:

```json
{"type": "advisor_redacted_result", "encrypted_content": "...", "stop_reason": "max_tokens"}
```

Encrypted `advisor_redacted_result` content and plaintext `advisor_result` content both include this `stop_reason`, for any advisor model. It is absent unless the tool definition sets `max_tokens`.